A team lead at a logistics firm noticed that his developers sometimes started the day on an older or smaller model than he expected. Nothing had crashed, so nobody had complained, but he wanted to decide the timing of model changes himself.

What he saw was Claude Code's startup fallback on Google Cloud's Agent Platform (formerly Vertex AI). When the default model is unavailable at launch, Claude Code drops to an earlier or lower-tier model. The fallback does not give him a say in when the team changes models. Pinning model versions does. A pin ties an alias to one Agent Platform model ID through an `ANTHROPIC_DEFAULT_*_MODEL` environment variable:

```bash
export ANTHROPIC_DEFAULT_OPUS_MODEL='claude-opus-4-8'
```

With pins in place, the administrator controls when users move to a new model.